**Security (MCP tunnels, Claude Platform): subjects covered**

Anthropic's Security guidance for MCP tunnels on Claude Platform deals with three subjects. The first is hardening, the second is credential rotation, and the third is breach response. It is one of the recommended follow-ups once the tunnel stack has been deployed to Kubernetes with the Anthropic Helm chart, and it is found at https://platform.claude.com/docs/en/agents-and-tools/mcp-tunnels/security. MCP tunnels themselves remain a research preview on Claude Platform, so trying them depends on first requesting access.